**When the ERP says reorder but nothing has sold**

A NetSuite reorder point of 24 with 6 units on hand suggests ordering 18. If the item has sold nothing in 28 days, that order turns working capital into "shelf decoration," because a reorder point entered in the ERP years ago has gone stale. The better answer in this illustrative case recommends no reorder, reports six units and USD 340 tied up, and says they are worth clearing. The guidance comes from inventory-planner, a skill in Anthropic's small-business plugin, which reads 28 days without sales as a signal to stop buying.